An operations lead doubts that a short prompt can handle a question whose answer is spread across two tables, since her staff list stores only a department number and the department names live elsewhere. She expects to need something elaborate.

A very similar case appears in the Claude Cookbook guide "Text to SQL with Claude" (September 23, 2024), a Python walkthrough that calls the Claude API with `claude-sonnet-5-5`. Its SQLite database has an `employees` table with a `department_id` column and a `departments` table with `id` and `name`. The basic prompt held only instructions, the schema (tables and columns) and the question "What are the names of all employees in the Engineering department?" Claude wrote a join, a query that combines rows from both tables:

```sql
SELECT e.name
FROM employees e
JOIN departments d ON e.department_id = d.id
WHERE d.name = 'Engineering';
```

She starts with the same three-part prompt for her own tables.